**When a message thread errors out, is resending the whole history ever correct, or is that just giving up?**

It is often the intended recovery, and it's called replay. On the Claude API's message threads beta (header `message-threads-2026-08-12`), you replay by sending the full conversation, new messages included, with `system` and `tools` in a new create request:

```json
"thread": {"type": "create"}
```

Three error codes lead there:

- `thread_not_found` (404): the API can't continue the thread, and replay is the fix.
- `thread_already_continued` (400): replay if your client never received the response that continued that `id`. If it did, continue from the thread's latest response `id`.
- `thread_continue_in_flight` (400): replay is one option. The other is to let the running request finish and continue from its response `id`.